Once it finishes, the grow-pipeline skill in Anthropic's small-business plugin suggests where to go next. The natural step is `speed-to-lead`, which catches the replies and new inbound that the outreach generates before they cool. Two nearby options are `/reactivate`, for winning back customers already lost, and `growth-pulse`, for seeing whether the pipeline push shows up in the numbers. Claude offers at most three and skips any the owner already declined in that session.